**Briefing for Quality Managers and Estimators: Checking Numbers in Claude for Manufacturing Reports**

*What governs the numbers.* Claude for Manufacturing, a reference-implementation plugin in Anthropic's claude-plugins-official GitHub repository, keeps its number-handling rule in `shared/computed-figures.md`, headed "Computed figures — a number is printed, never retyped." The rule covers every skill in the plugin that reports a number.

*The risk it addresses.* A skill can complete an analysis correctly and still write its summary from memory, producing confident but wrong counts and ratios. One illustration in the file is a summary claiming "3.1× the control limit" when the division yields 2.36. The file observes that a quality manager or an estimator checks figures of this kind first.

*Why the check is visible.* In the file's words, "A rule that says "check your numbers" is a rule nobody can see being skipped." The check is therefore an output and not an intention. It takes the form of a figures block, a table produced by code that lists each figure, its value, what it was computed from and the filter or query used. A reader can test it without re-running anything.

*Two tests to apply.* First, match the prose to the block. Every number in the narrative, in a table or in a headline should appear in the block with an identical value, and one that has no row is a defect. Second, add up the subtotals. Where 126 records matched, the exact and normalized match rows should sum to 126, and each row should equal the sum of its classes. Skills are told to repair a block that fails this arithmetic before writing anything from it.